A retail analytics firm reaches Claude through Claude Platform on AWS, while a sister team uses Claude Models on Google Cloud (Anthropic managed). Both teams use Terraform and want to point it at their own cloud.

The Anthropic Terraform provider (`anthropics/anthropic`, in beta) handles both through its `platform` argument. Claude Platform on AWS takes a region, an account ID and a workspace:

```hcl
provider "anthropic" {
  platform       = "aws"
  aws_region     = var.aws_region
  aws_account_id = var.aws_account_id
  workspace_id   = var.workspace_id
}
```

Claude Models on Google Cloud (Anthropic managed) takes a project and a workspace:

```hcl
provider "anthropic" {
  platform             = "google_cloud"
  google_cloud_project = var.google_cloud_project
  workspace_id         = var.workspace_id
}
```

Each team declares the variables that its block refers to. Neither block includes `organization_id`, which these two platforms refuse.